The continuation loop for async tools on the Claude Messages API takes over when Claude's response has a `stop_reason` of `end_turn` while calls answered with `status: "running"` are still unfinished. Each pass has the same parts. The application waits until one running call has a result to send, and there is no `wait` call to answer during that time. It sends a `user` message holding the late `tool_result` blocks. Then it handles Claude's response, which can call tools or end the turn again. The loop repeats until no call is running.